**Who closed this issue, a person or the system?**

An engineering manager at a game studio watches the number of open Claude Security findings fall overnight and wonders whether his developers did the work or something automatic did. The Compliance API feed, `GET /v1/compliance/activities`, logs these state changes as `claude_security_finding_updated`.

The activity covers a finding being resolved or reopened. Its `action` takes the value "reopened", "resolved" or "unspecified". The finding is named in `finding_id` ("find_...") and its scan project in `scan_project_id` ("spj_..."). Changes come from either a user or an automated Claude Security process. In the automated case, `actor` is a system actor, and its service field names the process responsible. By filtering on `activity_types[]=claude_security_finding_updated` and grouping the results by actor, he can separate manual closures from automated ones.